The 400 error for unsupported async tools use on the Claude Messages API has two separate triggers tied to availability. It occurs when the request's model is older than Claude Opus 4.8, and it occurs when the organization has HIPAA readiness enabled, because async tools aren't available to those organizations. In both cases, any one of three elements causes it: the wait tool (`wait_20261101`) in `tools`, a running result (a `tool_result` with `status: "running"`), or a late result, which is any result for a call after its first one.